# Token validation in a C# MCP server

An MCP server acts as an OAuth resource server: it checks access tokens that an authorization server issued. With the MCP C# SDK on .NET 10, that checking is done by ASP.NET Core's `AddJwtBearer`, which fetches the authorization server's signing keys and then verifies four things about each token: its signature, issuer, audience, and lifetime.

```csharp
options.MetadataAddress = "https://auth.example.com/.well-known/oauth-authorization-server";
options.BackchannelTimeout = TimeSpan.FromSeconds(5);
options.MapInboundClaims = false;
options.TokenValidationParameters = new TokenValidationParameters
{
    IssuerValidatorUsingConfiguration = (tokenIssuer, _, _, configuration) =>
        tokenIssuer == issuer && configuration?.Issuer == issuer
            ? tokenIssuer
            : throw new SecurityTokenInvalidIssuerException("Unexpected issuer"),
    ValidAudience = mcpServerUrl,
    IgnoreTrailingSlashWhenValidatingAudience = false,
    ClockSkew = TimeSpan.FromSeconds(30),
    NameClaimType = "sub",
    ValidAlgorithms = [SecurityAlgorithms.RsaSha256],
};
```

**Metadata.** The `Authority` option searches only for OpenID Connect Discovery metadata. Setting `MetadataAddress` instead points the handler straight at the URL where the authorization server publishes its metadata. The backchannel timeout is set to five seconds.

**Issuer.** The issuer is the identifier of the authorization server, such as `https://auth.example.com`. `ValidIssuer` is not strict enough alone, because the issuer named in the downloaded metadata would be accepted too. The custom validator demands that both the token and the metadata name the expected issuer, and throws otherwise.

**Audience.** The audience is the URL that clients connect to, for example `http://localhost:3000/mcp`. Turning off `IgnoreTrailingSlashWhenValidatingAudience` means a trailing slash is no longer overlooked in that comparison.

**Lifetime.** Left at its default, the handler keeps accepting a token for five minutes past its expiry. `ClockSkew` cuts that allowance to 30 seconds.

**Algorithm and claims.** Only `RsaSha256` is listed as valid, `NameClaimType` is `sub`, and inbound claim mapping is switched off.